`claude attach <id>` opens the full conversation of a Claude Code background session, meaning a session that keeps running without a terminal attached. Claude Code v2.1.210 made three changes to it. The command began waiting while the background service is starting or reconnecting, where it had failed with a `job not found` or `still starting` error. It began reporting a session that finished during the attach as exited. It also began applying a terminal resize made during a slow attach once the attach completes. Background sessions are managed in agent view, which is in research preview.

```bash
claude attach <id>
```